The creative director of an ad agency sees her designers buried in incoming briefs and wants them spending more time on the actual designs. A comparable case appears in Anthropic's customer story on Asana. An unnamed leading outdoor advertising company was exploring AI to transform its creative request process. With Asana AI, Asana's Claude-powered offering, the company was able to triage requests, deliver tailored recommendations on ad designs, and streamline its ad creation process. The story says the result was more time for the company's teams to focus on being creative.